**Q: What does a briefing from the Common Room call-prep skill look like, and what happens when there's barely any data on the account?**

The template in the Common Room plugin's call-prep skill has Meeting Context, Company Snapshot (4–6 bullets), Attendee Profiles (3–4 bullets each), Signal Highlights (top 3 signals), Talking Points, Likely Topics / Objections and Recommended Call Outcome. Only sections with real data are included. The skill tells Claude never to invent deal context: no proposals, competitor comparisons, pricing, trial terms or objections that a tool call didn't return. With sparse data (few properties returned, no activity, null `sparkSummary`), it doesn't fill the template. It shows only what was returned plus any web findings, lists what's missing, and says what it can look up next.